**Questions and answers: restricting permission modes in the Claude Office add-in**

*Where are permission modes restricted?*
In `disabled_features`, a manifest key for the Claude Office add-in. It holds comma-separated slugs in `<domain>.<action>` form, naming features that the admin wants locked. Of the currently enforced slugs, five concern other features (`skills.authoring`, `thumbs`, `addin.access`, `file.upload`, `web_search`) and two concern permission modes. Unknown slugs are ignored for forward compatibility.

*What does `permission_mode.accept_all_edits` do?*
It holds users in "Ask before edits". Neither "Accept all edits" nor "Skip all permissions" can be switched on, and anyone already in one of them is moved back. "Always allow" choices for connectors (MCP servers) stay as they are.

*What does `permission_mode.dangerously_always_allow` do?*
It takes the "Dangerously always allow" button off approval cards, so users cannot switch to "Skip all permissions".

*Where do users who are already in "Skip all permissions" end up?*

| Slugs listed | Resulting mode |
|---|---|
| `permission_mode.dangerously_always_allow` only | "Accept all edits" |
| `permission_mode.accept_all_edits` only | "Ask before edits" |
| Both | "Ask before edits" |

```bash
disabled_features='permission_mode.accept_all_edits,permission_mode.dangerously_always_allow'
```

*Is there a more flexible mechanism?*
Yes. `access_policies`, the IAM-shaped successor to `disabled_features`, is a JSON array of allow/deny statements gating add-in features. It handles everything `disabled_features` handles and adds conditions, allowlists and per-statement attribution. Because building one usually means fetching label GUIDs from Purview, the claude-for-msft-365-install plugin provides a guided access-policies command, and its output is passed as a manifest key.